**Four cancellation anti-patterns in Claude API async tool loops**

An async tool call has a latest result in `messages` that says `running` until a final result ends it. Each mistake below appears when a user cancels or a process shuts down during such a call.

**The silent kill.** The application terminates the job and leaves `messages` untouched. Nothing errors, because the Claude API never requires a call to end. The cost arrives when the conversation is sent again: the latest result still says `running`, and Claude might wait for a result that will never come. Unless the real outcome can still be delivered, write a `failed` result.

**The paper cancel.** Here the application writes the `failed` result and assumes the job is dead. That result only informs Claude that the call has ended. The work continues until the application's own code stops it, so cancellation always has two parts.

**The double entry.** The handler appends the `failed` result beside an earlier result for the same call. A message can contain only one result for each call. When no response from Claude follows the call's last result, the `failed` result takes that block's place. If the displaced block was a progress update (a running result sent later with interim output), its output has to be copied into the new result or it is lost.

**The orphaned `tool_use`.** The handler closes the async call but forgets that Claude's last response contains a `tool_use` block with no result, such as a `wait` call that the application was holding. That block is answered in the same message as the `failed` result, and the recommended answer for a wait call is `A result arrived.` A server tool call or MCP connector call without a result in the last response is a different case, covered by the separate rules for requests with server tools.